A junior developer at a staffing company is writing her first Zoom app, which fetches a person's account, edits it, and eventually removes it. She sees similar permission strings with different endings and asks what the usual pattern is.

In the granular OAuth scopes reference of the partner-built Zoom plugin (anthropics/knowledge-work-plugins), most endpoints in the Zoom Users table list three variants of their scope, the OAuth permission string for that endpoint: one with no suffix, one ending in `:admin`, and one ending in `:master`. Her three operations all follow it:

```
Get a user      user:read:user     user:read:user:admin     user:read:user:master
Update a user   user:update:user   user:update:user:admin   user:update:user:master
Delete a user   user:delete:user   user:delete:user:admin   user:delete:user:master
```

The pattern holds for most Users endpoints and not all of them, so she checks the row for each additional endpoint she adds.